Before moving a podcast show-notes generator from Claude Fable 5 to its successor, a developer goes down an upgrade checklist. One line asks whether the new model handles data retention differently from the old one.

The rule carried over. Claude Fable 5.1 and Claude Mythos 5.1 launched on September 1, 2026 with the same requirement as Claude Fable 5: 30-day data retention. Neither model is available under zero data retention unless expressly authorized by Anthropic.

For this generator, which already runs on Claude Fable 5 under 30-day retention, switching to `claude-fable-5-1` changes nothing on that checklist line. An organization that operates under zero data retention is in a different position. It can't use Claude Fable 5.1 or Claude Mythos 5.1 under that arrangement without Anthropic's express authorization.